Slack's MCP (Model Context Protocol) server at `https://mcp.slack.com/mcp` can be given an OAuth credential in Claude Managed Agents (beta) by saving the `xoxp-...` access token in a vault, the platform's credential store. Assemble the type, server URL, token, expiry and refresh details into one array, pick a label such as "Alice's Slack", and pass them with the vault's ID to the PHP method `$client->beta->vaults->credentials->create`.

```php
$refresh = [
    'token_endpoint' => 'https://slack.com/api/oauth.v2.access',
    'client_id' => '1234567890.0987654321',
    'scope' => 'channels:read chat:write',
    'refresh_token' => 'xoxe-1-...',
    'token_endpoint_auth' => ['type' => 'client_secret_post', 'client_secret' => 'abc123...'],
];

$credential = $client->beta->vaults->credentials->create(
    vaultID: $vault->id,
    displayName: "Alice's Slack",
    auth: [
        'type' => 'mcp_oauth',
        'mcp_server_url' => 'https://mcp.slack.com/mcp',
        'access_token' => 'xoxp-...',
        'expires_at' => '2026-04-15T00:00:00Z',
        'refresh' => $refresh,
    ],
);
```